Projected cash inflows come out too high when invoices that customers have already paid in full are counted as money still to arrive. This can happen with QuickBooks data, where aging exports for accounts receivable sometimes contain invoices with a balance of USD 0. The warning comes from `gotchas.md`, which lists it as the first known edge case for the cash-flow-snapshot skill in Anthropic's Small Business plugin.